# Questions and answers: Slack workspaces in the Claude Tag beta API

**Which workspaces can an organization list?**
List Slack Workspaces (`GET /v1/organizations/claude_tag/slack_workspaces`) in Anthropic's beta API returns those that the organization owns and that are set up for Claude Tag, newest first by `created_at`.

**How is one workspace found from its Slack identifier?**
Pass `slack_workspace_id` to the list endpoint. The workspace comes back in `data`, which is empty when the workspace is not set up. A workspace of a Slack Enterprise Grid the organization has connected returns 404 until it is set up.

**What does a null setting mean?**
On a default read with Get Slack Workspace (`GET /v1/organizations/claude_tag/slack_workspaces/{id}`), `settings` holds what the workspace stores. Null means the setting is not set on the workspace and is inherited.

**How is the effective value read?**
Add `include_inherited=true`. The organization's Slack defaults are then taken into account, and `settings` holds what applies in the workspace. Should a settings level be unreadable, the answer is 503.

**Where did a given value come from?**
The `sources` field names the settings level behind each value, whether or not `include_inherited` is sent. Get Slack Channel has the same field, and there the source, not a null, tells a channel's own value from an inherited one.

**How are settings changed?**
Update Slack Workspace (`POST /v1/organizations/claude_tag/slack_workspaces/{id}`) is partial. An omitted setting keeps its value, and one sent as null is cleared so that the workspace inherits it. A single refused value means nothing in the request is stored.